Web search in Claude is best for straightforward, factual queries that can be answered with one or two tool calls, where a tool call is a single use of a tool, such as running a search. Checking the weather is a typical case. For comprehensive information gathering that requires five or more tool calls, Claude's research feature is the better fit.